**My plan for launching Claude Enterprise is one all-company email on go-live morning. Is that enough?**

One email falls short of what Anthropic's Claude Enterprise administrator guide recommends, which is a multi-channel communication plan spread over four stages.

Two weeks before launch, send communications that highlight benefits and use cases. On launch day, deliver an executive announcement, a getting started guide and the training schedule. During week 1 after launch, share tips and tricks along with success stories from your pilot users. From then on, keep a steady rhythm of weekly tips, monthly newsletters and quarterly business reviews.

Your go-live email fits the launch-day stage, but it needs the two-week lead-in before it and the follow-up communications after it.